An output style in Claude Code is a set of instructions that fixes Claude's role, tone, and response format for a whole session, so it shapes every response. It fits a voice, length, or format you want each time, and it also fits cases where Claude should act as something other than a software engineer. Claude Code includes a built-in Concise style for shorter responses. A custom style could, for instance, answer every question with a diagram first.